**I stored bare file IDs. Can the prefix tell me which endpoint to call later?**

*My table of Compliance API attachments has only an ID column. I figured `claude_file_` versus `claude_gen_file_` would sort it out.*

It won't, so add a column for the array that each ID came from. For downloading content or getting metadata, IDs are opaque strings, and you choose the endpoint by where the ID came from. Anthropic's sample Get chat messages response (Claude Enterprise only) has both prefixes inside one `generated_files` array, trimmed here to two fields:

```json
"generated_files": [
  {"id": "claude_gen_file_01TbR8wAcCeFhJkLnPqStUvX", "filename": "requirements_summary.csv"},
  {"id": "claude_file_01Qm7RzKdTgWnYbVx3HcLpE5", "filename": "requirements_tracker.xlsx"}
]
```

Both entries download through the content endpoint for `generated_files`. The prefix matters in a single case, which is deleting files that Claude gave a user.